The `Status` field in the file of a Model Context Protocol (MCP) Specification Enhancement Proposal (SEP) is the canonical record of where the proposal stands. The matching PR label exists for filtering. Authors do not edit `Status` or the labels themselves and ask their sponsor, the person acting for the sponsoring group, to do it. A sponsor who lacks write access to the branch sets the field through the author.